For math questions, the Claude API's code execution tool is used selectively. With the tool in the request, a supported model such as `claude-opus-5-6` runs code for non-trivial math, which covers large numbers, problems with many steps and results that are sensitive to precision. Simple arithmetic, well-known math facts and simple unit conversions get a direct answer from Claude, with no code run.